A freelance developer, Oskar, is asked to add a meeting feature he has never touched to a client's Windows Zoom app. He has no sample for it and wants an order of work.

The Zoom plugin in anthropics/knowledge-work-plugins gives a "Universal Recipe" for any Zoom Windows Meeting SDK feature, in six steps:

1. Find the header file, named `meeting_[feature]_interface.h`.
2. Identify the interfaces: one for callbacks, one for actions and queries.
3. Implement the event listener, the class whose methods the SDK calls.
4. Get the controller with `meetingService->Get[Feature]Controller()`.
5. Register the listener with `SetEvent` and use the controller's methods.
6. Test incrementally.

One recipe can cover every case because, in the guide's account, the SDK follows a consistent architectural pattern across all features. Oskar can therefore work from the feature's header, starting at step one.